**`anthropic-version`, `anthropic-beta` and the request body on Google Cloud**

The `anthropic-version` and `anthropic-beta` headers work on Claude Models on Google Cloud (Anthropic managed) exactly as they do on the Claude API. So do the request body, streaming and the response. Once the base URL, authentication and workspace handling are adapted, the rest of a request matches. Request size is the single exception: Messages requests and Token Counting requests are held to a lower size limit than on the Claude API.